Someone who keeps matters and documents in Consilio and wants Claude to search them needs a link between the two systems. That link has to give Claude the user's engagement, document and other Consilio data. The Claude marketplace lists a connector for this purpose under the name Aurora. Access through Aurora runs in one direction only, because the connector is read-only and retrieves Consilio data without modifying it.